**Symptoms of a blocked model in Claude Code**

A model is missing from the picker, typing `/model <name>` is refused, and launching with its ID through `--model`, `ANTHROPIC_MODEL` or the `model` setting opens the session on Default. These signs match a managed block in Claude Code v2.1.283 or later: either `deniedModels` lists the model, or `availableModelsMatch` is `"exact"` and `availableModels` leaves it out. Hooks and background requests are handled differently. If one asks for a model blocked by `deniedModels`, for instance through an agent hook's `model` field, the session's own model serves that request.